**`aws iam get-open-id-connect-provider` for Claude Tag**

The AWS CLI command `aws iam get-open-id-connect-provider` shows whether the IAM OpenID Connect (OIDC) provider for a Claude Tag AWS role connection was created correctly:

```
aws iam get-open-id-connect-provider --open-id-connect-provider-arn <provider ARN>
```

In the output, `Url` should be `identity.anthropic.com/agents`. The missing `https://` is expected, because AWS stores the URL without it. `ClientIDList` should contain `sts.amazonaws.com`, the audience of Claude Tag's tokens.